Every Friday a DevOps engineer copies usage figures by hand into a prompt so that his manager gets a productivity report. He would rather have a script fetch the numbers and run the prompt.

For weekly automated Claude Code reports, the GitHub repository anthropics/claude-code-monitoring-guide suggests a bash script, given as the template `weekly-report.sh`:

```bash
#!/bin/bash
# weekly-report.sh

# Gather metrics from Prometheus
METRICS=$(curl -s "http://localhost:9090/api/v1/query?query=..." | jq '...')

# Generate report
claude -p "Using the Linear MCP, analyze our team's velocity... $METRICS ..."
```

The script calls Prometheus, part of the guide's telemetry setup, with `curl -s` at `http://localhost:9090/api/v1/query`. It filters the response with `jq` into the `METRICS` variable and passes `$METRICS` into a `claude -p` prompt that uses the Linear MCP, Claude Code's connection to Linear, which must already be configured.

The Prometheus query and the `jq` filter are placeholders, shown as `...`, and the prompt text is abbreviated. He fills these in himself before running it.